`FORCE_HYPERLINK` controls whether Claude Code shows issue references such as `owner/repo#123` as clickable links when it doesn't detect hyperlink support in your terminal. A value of `1` turns the links on, and a value of `0` keeps the references as plain text.

```
FORCE_HYPERLINK=1
```

The line above is the value to use when you want the links in an interactive session even though detection came up empty.